Hannah, an operations analyst at a logistics firm, is building a table of her organization's Anthropic API caps from Terraform output. She needs to know which columns each row can have.

Her rows come from the `items` list of the `anthropic_rate_limits` data source, part of the Anthropic Terraform provider, which is in public beta. Every entry has four read-only attributes. `id` is the identifier of the rate-limit entry. `group` is the rate-limit group that the entry's limits apply to. `limits` holds the limiter values that apply to that group, and `models` gives the model names the limits apply to.

```hcl
data "anthropic_rate_limits" "all" {}

output "rows" {
  value = [for item in data.anthropic_rate_limits.all.items : {
    id     = item.id
    group  = item.group
    limits = item.limits
    models = item.models
  }]
}
```

Since all four are read-only, Hannah can report them from this data source but cannot set them in it.